**Q: I was about to put my grading rubric into `metrics_md` as an array of criteria objects. Correct shape?**

Not quite. In hillclimb's `state.json` (schema v2), `metrics_md` is a single string holding a free-text rubric written in markdown. It sits at the top level and is optional.

```json
"metrics_md": "## Rubric\n- accuracy: the answer matches the reference\n- tone: polite and concise"
```

Structured definitions go elsewhere: the required `metrics` array (`Metric[]`) is what defines what each example is graded on. Use `metrics_md` for the prose that explains the rubric to a human reader, and leave it out if you have none.